**Reading One Call Line by Line: `system.message` in the Claude Managed Agents Python SDK**

A booking assistant learns its user's timezone only after the session has started. This Python call hands that detail to the running Claude Managed Agents session:

```python
client.beta.sessions.events.send(
    session.id,
    events=[
        {
            "type": "system.message",
            "content": [
                {"type": "text", "text": "The user's current timezone is America/New_York."},
            ],
        },
    ],
)
```

**`client.beta.sessions.events.send`** is the method that delivers events, and it sits in the SDK's `beta` namespace.

**`session.id`** identifies the receiving session, and **`events`** is a list, here with a single entry.

**`"type": "system.message"`** marks the entry as privileged system-level context. The platform appends it as a `role: "system"` turn. The system prompt set by the agent definition's `system` field is left intact.

**`content`** is an array of text items, each written as `{"type": "text", "text": "..."}`. The array needs at least 1 item and takes no more than 1000.

Once accepted, the timezone applies to the accompanying turn and to each later one, so the application sends it a single time.

Two conditions can cause a rejection. First, the agent's primary model must be Claude Fable 5, 5.1 or 5.2, Claude Mythos 5, 5.1 or 5.2, Claude Opus 4.8 or later, Claude Sonnet 5.5 or later, or Claude Haiku 5.5; Claude Sonnet 5 is not supported. Second, a lone `system.message` like this one is refused while the session is idle with `stop_reason: requires_action`, that is, while tool events are still pending.